**Turning loaded documents into an index for RAG with Claude and LlamaIndex**

Documents that have been loaded still need an index before a query engine can be built on them. In the Claude Cookbook's Python notebook "RAG pipeline with LlamaIndex", dated March 1, 2024, one call covers this stage of the retrieval-augmented generation (RAG) pipeline, with `documents` (the output of the load step) as its only argument:

```python
from llama_index.core import VectorStoreIndex

index = VectorStoreIndex.from_documents(
    documents,
)
```

The class responsible is `VectorStoreIndex` from `llama_index.core`, and the method is `from_documents`.